A graduate student has inherited a folder of Python analysis scripts from a former lab member. The scripts have no type annotations and take hours to finish, so she would like to find type mistakes without running them.

Two features of the Pyright LSP plugin for Claude Code fit her case. One is static type analysis without runtime execution, which means the code is examined without being run. The other is type inference for unannotated code, so scripts lacking annotations can still be analyzed. The plugin's listing in the Claude marketplace names four key features in all; the remaining two are real-time type error detection and reporting, and code diagnostics and quality feedback. Pyright itself is Microsoft's static type checker for Python, and after installation she can ask Claude to "check this file for type errors".